A rooftop-solar installer has an agent preparing permit packets, and the office wants a status page that refreshes when something changes. Its developer sees that Anthropic's notification holds little beyond identifiers and wonders which one to look up.

Claude Managed Agents webhooks are thin by design: an event type plus resource IDs. The handler first reads `data.type` to learn what happened, then fetches the affected resource using the ID field named for it. For a session that field is `data.session_id`. The generic `data.id` is deprecated and should not drive the lookup. In the Python SDK, after `client.beta.webhooks.unwrap()` returns the verified `event`:

```python
data = event.data
match data.type:
    case "session.status_idled":
        session = client.beta.sessions.retrieve(data.session_id)
        notify_user(session)
    case "vault_credential.refresh_failed":
        alert_oncall(data.vault_credential_id)
```

`notify_user` and `alert_oncall` are the installer's own functions. The second case follows the same naming rule, reading `data.vault_credential_id` for a vault credential.